**The first step of Gmail setup for Anthropic's email demo**

Connecting Gmail to the Email Agent Demo, Anthropic's Claude Code SDK sample email client for local development, calls for an App Password in place of the normal one. Generating it depends on an earlier step: the Google account needs 2-Factor Authentication turned on. To enable it, go to myaccount.google.com/security, the Google Account Security page, click "2-Step Verification", and follow the setup.